**I remember one bad zip in our HTTPS plugin marketplace stopping the whole sync in Claude Desktop on 3P. Does a wrong hash still take everything down?**

Only before Claude Desktop 19.39161.0. In those versions, a single failed archive makes the app install nothing from that fetch and try again on the next sync.

From 19.39161.0 onward the failure stays with the one plugin. Claude Desktop checks each archive against the `sha256` listed in `marketplace.json` before unpacking it. An archive that fails to download, or fails that digest check, isn't installed, and the marketplace's other plugins remain available. Any device that already has the affected plugin keeps its earlier version.